# Pre-launch checklist for a recurring Claude Fable 5 agent

Use this list before scheduling a Claude Fable 5 agent that runs repeatedly with no one supervising.

**Memory**

- [ ] The agent has a writable place for notes. Claude Fable 5 does particularly well when it can log lessons from one run and look them up in another, and a Markdown file is sufficient.
- [ ] If past sessions exist, the notes have been seeded from them. Replace `[X]` with the notes location in this prompt:

```text
Reflect on the previous sessions we've had together. Use subagents to identify core themes and lessons, and store them in [X]. Make sure you know to reference [X] for future use.
```

**Autonomy**

- [ ] A system reminder says the user is not watching live and cannot reply mid-task, so questions such as "Shall I…?" block the work.
- [ ] It lets reversible actions that follow from the original request proceed without asking.
- [ ] It directs the model to check its closing paragraph and, on finding a plan, question, next-steps list or promise of undone work, to perform that work with tool calls.
- [ ] It allows the turn to end only when the task is complete or waiting on input that only the user has.

**Messages to the user**

- [ ] You have decided whether `send_to_user`, a client-side tool that displays a message mid-task, is needed. It is needed when your UX relies on verbatim content or direct interaction before completion. For routine progress narration, the model's summaries are typically adequate.
- [ ] If the tool is defined, the system prompt tells the model to call it between tool calls for content that must be read verbatim. Without that instruction Claude Fable 5 rarely uses it.
- [ ] Narration and reasoning are excluded from the tool.